Pendo spent about three months on homegrown solutions before it adopted Claude Managed Agents, and those solutions did not work for it, according to Chief AI Officer Zain Lakhani. During that period the product analytics company was responsible for all the infrastructure around the agent. Lakhani gave session management as an example: sessions were stored on disc, and Pendo had to locate, retrieve, upload and re-download them for every interaction. The shared memory layer required the same kind of manual work.